**Decision guide: whom the "Meet Claude Duet" webinar was meant for**

Anthropic scheduled its webinar "Meet Claude Duet: Your Proactive Agent for Work" for Dec 17, 2026. The cases below match a prospective attendee's situation to what the session planned to offer.

**A person with a heavy workload.** This was the intended audience. Anthropic aimed the session at anyone who has a lot on their plate and wants to make room for their best work. Claude Duet itself is an Anthropic app for busy professionals.

**A person without technical training.** The session fit here as well, since Anthropic said that no technical background was needed.

**Someone unfamiliar with the term "proactive agent."** The agenda covered what one is. In Claude Duet, the term describes Claude coming to the user first. Anthropic says that Claude knows what needs the user and keeps work moving without being prompted constantly.

**A current user of the Claude app.** How Claude Duet differs from the Claude app was on the agenda.

**Someone who already works with several Claude products.** The session planned a walkthrough of how to use Claude Duet alongside them.

**A person concerned about keeping control of an agent.** The webinar was to cover the three tools that Claude Duet gives users for this purpose, which are decision cards, standing rules and browser handoff.